**Send it or omit it: optional fields when creating a Claude API external key**

Several optional fields of `POST /v1/organizations/external_keys`, the Claude API call that creates a CMEK (customer-managed encryption key) config, change behavior depending on whether they are present.

**`user_profile_id`.** Ask whose key this is. A user profile represents one of your customers.
- For a customer's key, send that customer's user profile ID. The key is then bound to the profile and can be attached only to a Workspace that has the same user profile.
- For your organization's own key, omit the field. This is the only situation in which leaving it out is correct. An unbound key can be attached only to a Workspace without a user profile.

Neither choice can be revised. A binding stays as it was created, and a key created unbound cannot receive a user profile afterwards.

**`client_id` (Azure Key Vault `provider_config`).** This is the Azure AD application (client) ID. Leave it out and Anthropic's multitenant app is used. Supply it only when a single-tenant app registration in the customer's directory is being used.

**`region` (AWS `provider_config`).** Either choice is valid. When you omit the AWS region, it is worked out from `kms_arn`, the full ARN of the KMS key.

**`role_arn` (AWS `provider_config`).** Always omit it. The field held an IAM role ARN, is now deprecated, and has no effect because the API ignores whatever it contains.

| Field | Send when |
|---|---|
| `user_profile_id` | The key belongs to a customer |
| `client_id` | A single-tenant Azure app registration is used |
| `region` | You want to state the AWS region explicitly |
| `role_arn` | Never |